**Pipeline of the Multi-Agent Research System demo**

The Multi-Agent Research System, a Python demo in `anthropics/claude-agent-sdk-demos`, processes a request in stages. Its Lead Agent, the coordinator, first breaks the request into 2-4 subtopics. It then spawns Researcher subagents (helper agents with a delegated task) in parallel, and they search the web. Next, the Lead Agent spawns a Data Analyst, which extracts metrics and generates charts. In the last stage it spawns a Report Writer, which creates the final PDF report.